Is research fetched the same way as CRM and portfolio data in /pre-meeting?

No, it uses a different dispatch. In the `/pre-meeting` skill of Anthropic's Claude for Financial Advisors plugin, client data sources are read by `source-extract` subagents, while the research platform (source 9 in the skill's numbering) gets a `research-read` dispatch. Its timing depends on where the topic came from. A topic the advisor named goes out in the same message as the main data pull. If a book-of-record question is open, asking which of two overlapping systems is authoritative, that research read waits for the answer and goes out with the overlapping reads. A topic that the pull itself turned up is dispatched once the pull is back.